**Does the Go compiler or Anthropic's client library catch it when a `MessageNewParams` literal is missing its token limit?**

No error comes from the client. The Anthropic Go SDK doesn't check whether you set required body or query fields before sending a request. `MaxTokens` is a required primitive, so when it's unset its zero value goes out as `0`. The Claude API can accept that value and return no output, which means a missing field may show up only as an empty answer. Put the limit in every request you build:

```go
message, err := client.Messages.New(context.TODO(), anthropic.MessageNewParams{
	Model:     anthropic.ModelClaudeOpus5_6,
	MaxTokens: 1024,
	Messages: []anthropic.MessageParam{
		anthropic.NewUserMessage(anthropic.NewTextBlock("Explain goroutines.")),
	},
})
```